A language tutoring app built on .NET has two needs for every reply from Claude. The student should see the words appear live, and once the reply ends, the app should store the complete answer along with its usage.

The Claude API C# SDK covers both with `MessageContentAggregator`, a helper that collects stream events while the code reads them. The developer creates the aggregator, adds `.CollectAsync(aggregator)` to the stream, and handles events in the loop. After the loop, `aggregator.Message()` returns the final `Message` that the SDK built. This takes one pass over the stream, which matters because each pass sends a new request.

```csharp
var aggregator = new MessageContentAggregator();
await foreach (RawMessageStreamEvent streamEvent in client.Messages.CreateStreaming(parameters).CollectAsync(aggregator))
{
    if (streamEvent.TryPickContentBlockDelta(out var delta) &&
        delta.Delta.TryPickText(out var text))
    {
        Console.Write(text.Text);
    }
}
Message message = aggregator.Message();
```